# Troubleshooting AWS upstreams in the Claude apps gateway

These entries cover failures after editing the `upstreams` section of `gateway.yaml` for the `bedrock` (Amazon Bedrock), `mantle` (Bedrock's Mantle endpoint) or `anthropicAws` (Claude Platform on AWS) providers.

**The gateway exits with `Unrecognized key(s) in object: 'assume_role'`.**
A `mantle` upstream has an `assume_role` block and the gateway is too old for it. The block, which has the same keys as on a `bedrock` upstream, `session_name` included, needs Claude Code v2.1.318 or later. That threshold is higher than the one for the `mantle` provider itself, which is v2.1.283 or later on every replica.

**Startup is refused after adding a `mantle` upstream.**
Look for a `bedrock` upstream that sets `guardrail`. Bedrock guardrails aren't applied to requests the gateway sends to Mantle, and it won't start with a `mantle` upstream alongside any `bedrock` upstream that has one configured.

**`provider: anthropicAws` is rejected at boot.**
Releases before Claude Code v2.1.198 don't accept this provider. Upgrade the gateway.

**An `anthropicAws` upstream with explicit SigV4 credentials fails at boot.**
`auth.aws_access_key_id` and `auth.aws_secret_access_key` come as a pair, and supplying only one stops the boot. `auth.aws_session_token` may be added next to them.

```yaml
auth:
  aws_access_key_id: ${AWS_ACCESS_KEY_ID}
  aws_secret_access_key: ${AWS_SECRET_ACCESS_KEY}
```

**One developer's requests never go through an upstream that sets `session_name`.**
The `session_name` key in `assume_role` names a token claim, `email` or `sub`, that becomes the developer's AWS session name. A developer whose token lacks that claim isn't served through the upstream. The operator log suggests two fixes: switch to `session_name: sub`, which names sessions by user ID, or set `oidc.email_claim`.